Everything behind a wine-cellar inventory app runs on Google Cloud, and its backend engineer has started building a container that clones a repository, lets a model edit it and pushes the result. He assumes a hosted version of this is offered only through Anthropic's own API.

GitHub access in Claude Managed Agents does this job, and three platforms offer it through the Managed Agents API:

- Claude API
- Claude Platform on AWS
- Claude Models on Google Cloud (Anthropic managed)

The third entry matches his setup. On each platform the feature is in beta, and it covers all models that the feature supports, including `claude-opus-5-6`, `claude-sonnet-5-6` and `claude-haiku-5-5`. He creates an agent that declares the GitHub MCP server, then a session whose `resources` array holds a `github_repository` entry. The required beta header is `managed-agents-2026-04-01`.